**My understanding is that Zencoder's "Zero VPC Architecture" runs locally from a command line, inside the customer's own security boundary. Do I have that right?**

That's correct. Zero VPC Architecture is a local CLI-based (command-line) solution that enterprise customers can deploy within their own security perimeters. Zencoder intended it to eliminate the complex and costly traditional VPC (virtual private cloud) setups that many were forced to rely on. Anthropic's case study says that, using the Claude Code SDK, Zencoder offers two routes: zero-VPC deployment for enterprises with strict security standards, and instant self-serve adoption for entry-level users.